Reading traffic logs for a legacy support-desk integration, Rosa sees the same tool invoked twice with different ids and suspects a duplicate-request bug.

She is looking at the normal message flow of Model Context Protocol (MCP) sampling in protocol version 2026-07-28. Sampling lets a server request a model generation through the client. The client first sends `tools/call` with id 1. A server that needs more information responds with an `InputRequiredResult` carrying a `sampling/createMessage` request, made of messages plus tools. The client forwards the approved request to the LLM and obtains the generation. It then replays the original request as a new `tools/call` with id 2, which returns the approved response to the server. The second call in Rosa's log is that replay.

Sampling is deprecated as of that same version, so existing implementations SHOULD migrate to integrating directly with LLM provider APIs and new ones SHOULD NOT adopt it.